**What a MYOB user can and cannot get at tax time**

A quarterly tax estimate needs net profit, and MYOB supplies it read-only, broken down by month or quarter and compared with the prior year. A 1099 payee list is a different matter: no contractor or payee detail is available, so Claude is told to say so and turn to PayPal, Stripe or a CSV. Bank balances are also missing, and data older than the current and prior two financial years is unavailable. The tax-season-organizer skill of Anthropic's Small Business plugin accordingly lists MYOB for its quarterly mode alone.